`CLAUDE_RUNNER_CLIENT_PLATFORM` names the client surface that created a session in a Claude Code self-hosted environment (public beta on Team and Enterprise plans). Values include `web_claude_ai`, `desktop_app`, `ios`, `claude_code_cli`, and `scheduled_trigger`. Anthropic records the value once at session creation, so the runner's wrapper script and every lifecycle hook see the same one. Use it only for adoption analytics and labelling, not as an authorization signal. It is unset when the session has no recorded or recognized surface, and it requires Claude Code v2.1.229 or later.